**Recipes for beta `Type` properties in the Claude C# SDK v13**

Package version 13.0.0 of `Anthropic` targets API version `2026-10-21`. In it, a `required` property that can hold just one value no longer has an enum. Each recipe below handles one task that this affects in beta Managed Agents and Environments code.

**Recipe 1: construct an object in one short expression.** When removing `Type` leaves a class with exactly one required property, the class has a constructor that accepts it. When none is left, the constructor takes no arguments.

```csharp
new BetaManagedAgentsTextBlock("Hello Claude!");
new BetaManagedAgentsAlwaysAllowPolicy();
```

**Recipe 2: test the type of an object you received.** The property is now a `JsonElement`, so read its string and compare.

```csharp
// v12
if (message.Type.Value() == BetaManagedAgentsAgentMessageEventType.AgentMessage) { }

// v13
if (message.Type.GetString() == "agent.message") { }
```

Go SDK v2 code makes the equivalent move and compares response fields with the string.

**Recipe 3: find out which variant a union holds.** A union is a type that wraps one of several classes. Its `TryPick*`, `Switch`, and `Match` methods are the same in v13 as in v12, and they remain the way to distinguish variants.

**Recipe 4: set an optional `Type`.** Optional properties are outside the change and still use an enum. `BetaManagedAgentsGlobToolConfigParams.Type` is one such property, and `BetaManagedAgentsBashToolConfigParams.Type` in Go SDK v2 keeps its enum for the same reason.

**Recipe 5: fix a reference to an optional enum that moved.** Two of the retained enums were renamed, not deleted. Write `Anthropic.Models.Beta.Environments.Type` where v12 code said `BetaPackagesType`, and `Anthropic.Models.Beta.Agents.Type` where it said `BetaManagedAgentsBashToolConfigParamsType`.